**Q: I can compute a fit by hand and get the right answer, but I have no intuition for why it lands where it does. I figured Claude could only explain it to me in more text. Is that right?**

No, Claude can give you something to manipulate. In the Claude Academy task "Apply a formula as you learn it," Claude builds a blank scatter plot right in the conversation. You place the points yourself, drag them around, and watch what happens to the fit.

This approach is meant for your exact situation: you can do the calculation but don't yet have a feel for it. Ask Claude for an empty scatter, add a few points, move one, and see how the fit responds.